An events producer is preparing a product webinar embedded on a company site and wants the sharpest picture available. Her engineer is also testing on a development server that lacks the production response headers.

In Client View of the Zoom Meeting SDK for Web, HD video requires SharedArrayBuffer. The `zoom-meeting-sdk-web` skill in the Zoom plugin of Anthropic's knowledge-work-plugins repository lists two HD options on `ZoomMtg.init()`. `enableHD` turns on 720p and defaults to true for version 2.8.0 and later. `enableFullHD` turns on 1080p for webinars and defaults to false, so the producer's webinar needs it set explicitly.

The `disableCORP` option is meant for development without COOP/COEP headers. The skill's quick start sets it from the browser's state to auto-detect SharedArrayBuffer:

```javascript
ZoomMtg.init({
  leaveUrl: 'https://yoursite.com/meeting-ended',
  enableFullHD: true,
  disableCORP: !window.crossOriginIsolated,
});
```